Two days before a release, Amara is finishing the firmware for a greenhouse sensor. She would like advice on automating parts of her work in Claude Code, but she doesn't want the tool that gives the advice to edit anything in her working tree. Can she ask now, or must she wait until the release is out?

She can ask now. The skill in the Claude Code Setup plugin (`plugins/claude-code-setup` in anthropics/claude-plugins-official) is read-only: it analyzes a codebase but doesn't modify files. Claude uses the skill to scan the code and recommend the top 1-2 automations in each category, namely MCP servers, skills, hooks, subagents and slash commands. The result is a set of recommendations, and the skill leaves her files as they were.

Amara can make a request such as:

```
"what hooks should I use?"
```